Hold off on restarting a self-hosted Claude Managed Agents server when a risk detection check won't run or an expected email never comes. The server log should be searched before any restart, and the command that prints it depends on how the server was deployed. With Docker Compose, it's `docker compose logs migrate cma-server`. With Kubernetes, the log comes from `kubectl -n cma-server logs -l anthropic.com/role=server --tail=-1 --prefix`.